An online fitness studio streams group classes in the browser using the Zoom Video SDK. With two people on screen everything looks fine, but as more members join, the video slows badly. The frontend developer, Amara, built the grid by giving each participant a rendering control of their own.

That design is the likely culprit. For the Video SDK on the web, the Zoom plugin, a partner-built plugin in Anthropic's knowledge-work-plugins repository, says in its known-limitations reference: "Use ONE rendering control for all videos, not one per participant." The reason it gives is that multiple rendering controls severely degrade performance.

In Amara's grid, every new member adds another control. Following the reference, she restructures the page so that a single rendering control handles all the participants' videos, however many people join the class.